# Troubleshooting: Messages API calls succeed, but EFS doesn't seem to apply

**Applies to:** platforms that offer Enterprise Frontier Safeguards (EFS) to their customers on Claude Platform.

**Symptom.** A customer's Messages API requests return normally, yet you suspect they aren't going through the workspace where EFS is on.

**Likely cause.** The credential decides the route. Whichever workspace the credential acts on is the one that handles the request, and Claude Platform can complete a request in another workspace with no EFS at all. Success is not evidence of the right workspace.

**Check by credential type.**

1. Testing from your own machine with CLI sign-in? Run `ant auth status` to confirm where you are signed in. If it's the wrong place, sign in under a CLI profile for the EFS workspace, run `ant profile activate <profile>`, and check `ant auth status` again.
2. Running a workload with a federation token? When the federation rule spans several workspaces, the token exchange needs `workspace_id` set.
3. Holding a credential that is valid for several workspaces? Send the `anthropic-workspace-id` header to pick one.
4. Using a Developer API key for a single workspace? Its scope fixes the workspace, so a key scoped elsewhere sends traffic elsewhere.

**A misleading clue.** Working onboarding calls prove little here. The user profile and eligibility list calls accept a credential for any workspace in the organization carrying customer traffic. A CLI sign-in or a Workload Identity Federation token with the `workspace:developer` scope can onboard customers correctly while acting on a workspace other than the one your Messages API traffic needs.